**Test sign-in** is a control on the Single sign-on step of the Claude for Government tenant setup wizard. A tenant administrator uses it after connecting single sign-on to check that the connection works. With single sign-on connected, people start signing in from a Claude app or from the web portal, and Claude for Government sends them from there to the agency's identity provider.